**Pressing Unlink to "reset" a customer**

A code review bot posts comments on pull requests, and one engineering team pays for the bot's Claude usage through Linked billing, part of Claude Platform OAuth (a beta service). When something looks off in that team's setup, the developer considers unlinking it as a quick reset, expecting reviews to continue in the meantime.

They would not continue. A connection is the record that ties the customer's Claude organization to its user profile in the developer's organization. Unlinking ends that connection and stops new requests that bill the customer. Billing returns only after the customer approves the app again and the bot's back end exchanges the code from that new approval. The approval by itself does not lift the stop; the code exchange has to follow. The developer should therefore treat an unlink as an interruption of customer-billed reviews and plan for it.